# Postmortem: the guide that repeated its opening words

**Symptom.** Long documents from our writing service sometimes started a passage twice, as in "An indAn index is a structure…". The service uses Resumable Messages, the Claude API beta (header `resumption-2026-10-08`) that lets one assistant turn pause and continue in a later request through a resumption token.

**Cause.** Our client builds responses from raw stream events. When a response paused inside a `text` block, the client saved the partial text as if it were a finished block. After the resuming request, it glued the completed block onto that fragment. The joining step was never needed. A block that a pause interrupted arrives in `content`, once it completes, with all of its output from every request of the turn.

**What we had misread.** A paused response sorts its output into two fields with different jobs:

| Field | Holds | Goes back in `messages`? |
|---|---|---|
| `content` | Complete blocks | Yes |
| `incomplete_content` | Unfinished items, such as `incomplete_text` | No, information only |

A client that works from stream events has to make the same split itself: a block that closes with `incomplete: true` stays out of `content`.

**Fixes.**

1. The stream assembler now discards from `content` every block that closes with `incomplete: true`. Requests remain streamed, as long requests should be.
2. The text-joining function is deleted.
3. During review we found a second defect: each pause appended a fresh `assistant` message. A turn has exactly one `assistant` message at the end of `messages`. On the second and later resumes, the new complete blocks are added to that message, and the request carries the token from the newest paused response.